**Q: We run Claude Code cloud sessions on our own runners with the reference Stop hook that reminds Claude to commit and push. Can I assume work inside our submodules is covered too?**

A: Only partly. The reference Stop hook for Claude Code self-hosted environments, which are in public beta on Team and Enterprise plans, looks at which commit each submodule is on. That leaves two gaps:

* **Uncommitted files in a submodule** produce no prompt, so that work stays only on the runner's disk.
* **Unpushed commits in a submodule** aren't checked. The parent repository can end up pointing at a submodule commit that nobody else can fetch.

What the hook does catch is a new submodule commit that the parent repository hasn't recorded yet.